**Navigation problems in an Agent Skill: layout issue or link issue?**

*Experienced dev here. I traced a run of my reporting Skill. Claude started with a file I meant as a last step, and it never followed my pointer to `reference/guide.md`.*

Those are two separate symptoms with two likely causes. When Claude reads an Agent Skill's files in a sequence you didn't anticipate, the structure might be less intuitive than it seemed while you were writing it, so look at how the files are organized.

The unfollowed pointer is a missed connection. If Claude fails to follow a reference to an important file, the link might need to be more explicit or more prominent. Both are possibilities to check, not certainties, so change the Skill and observe another run.